A mismatch between the SSO email and the SCIM email is a known issue when Claude is connected to Ping Identity, so SAML and SCIM must draw on identical attribute sources. In PingOne, the SAML `email` attribute uses Email Address. On Enterprise plans and eligible Console organizations that enable SCIM, that same Email Address attribute is the mapping target for `emails[primary].value`.